A date picker in a newsroom's internal tool breaks when an editor drags the end date before the start date: the request for Claude Code and Cowork sessions comes back as an error.

That is the expected behavior of the Compliance API's local session list for Claude Enterprise. It takes four creation-time bounds: `created_at.gte`, `created_at.gt`, `created_at.lt` and `created_at.lte`. Every value is an RFC 3339 timestamp, and the UTC offset is required. If a lower and an upper bound are both sent, the upper one must be later; equal values are allowed only for the pair `created_at.gte` and `created_at.lte`. Breaking that ordering rule yields 400 Bad Request, so the picker should validate before sending.

```bash
curl --fail-with-body -sS -G \
  "https://api.anthropic.com/v1/compliance/apps/sessions/local" \
  -H "x-api-key: $ANTHROPIC_COMPLIANCE_ACCESS_KEY" \
  -H "anthropic-version: 2026-10-21" \
  --data-urlencode "created_at.gte=2026-07-01T00:00:00Z" \
  --data-urlencode "created_at.lt=2026-07-08T00:00:00Z"
```